"Research platform — [provider] — For discussion" is a block in the Claude for Financial Advisors pre-meeting template, filled from what the template numbers as source 9. It leads Talking Points & Anticipated Questions, with only the underperformance point above it. The block has one entry per topic searched, exactly as returned and in the order the topics were searched. The Sources lines returned by the research read go elsewhere: under the "Sources and as-of" line of the Data Note near the top of the document.